**What developers see when a gateway policy's collector URL changes**

After an administrator points a Claude apps gateway managed policy at a collector by setting or editing `OTEL_EXPORTER_OTLP_ENDPOINT` in its `env` block, the change waits for consent in interactive sessions. Every developer the policy covers is asked to accept the endpoint before Claude Code (v2.1.265 or later, the minimum for direct export) starts using it. The prompt that collects this consent is the security approval dialog.